# Decision guide: how much should Claude do without asking?

Administrators of third-party (3P) Claude Desktop deployments have several controls over when Claude acts on its own. Claude Desktop v20.24353.0 (2027-01-05) added or changed four of them.

**Users want to see the approach before work begins.** Plan mode fits. The release brought it to chats and tasks: a user asks Claude to plan first, and Claude begins once the user has approved the plan.

**Code sessions should not start in Auto mode.** The release made new Code sessions on Claude Opus 4.6 and Sonnet 4.6 open in Auto mode, matching newer models, unless the user or a setting had selected a different mode. An organization that does not want Auto mode sets `autoModeEnabled` to `false`. That value switches it off for all models, not only for those two.

**Browser steps should not run unchecked.** Look at Bypass permissions, the mode that tasks label Skip all approvals. After this release, Claude's steps in the built-in browser and in Chrome ran in that mode without Auto mode's check and mostly without asking. Deny and ask rules continued to apply. To remove the mode, set `disableBypassPermissionsMode` to `true`.

**Web fetch should stay away from one domain.** Use a domain entry in `disabledBuiltinTools`, the setting that disables built-in tools:

```
WebFetch(domain:example.com)
```

The release made entries of this kind apply to web fetch equally in chats, tasks and Code sessions.

The two switches have opposite polarity. Auto mode goes off with `false` on `autoModeEnabled`, while Bypass permissions goes off with `true` on `disableBypassPermissionsMode`.